Before reaching any of the four core topics, a learner in Claude Academy's "AI Capabilities and Limitations" course meets three introductory lessons. The first is "Intro to AI Capabilities and Limitations", the second is "What We Mean by AI", and the third is "How AI Gets Its Character". All three are grouped under the section heading "Getting started".